**`text_stream` only gives me strings. Where do I get the stop reason?**

Anthropic Python SDK. I print chunks in a loop and can't see whether Claude's response was refused.

**Answer:** Call `stream.get_final_message()` after the loop and test its `stop_reason`:

```python
client = anthropic.Anthropic()
messages = [{"role": "user", "content": "How do I prevent buffer overflows in C?"}]

with client.messages.stream(
    model="claude-opus-5-6",
    max_tokens=1024,
    messages=messages,
) as stream:
    for text in stream.text_stream:
        print(text, end="", flush=True)
    response = stream.get_final_message()

if response.stop_reason == "refusal":
    messages.pop()
    print("\n[This response was stopped. Try rephrasing your message.]")
else:
    messages.append({"role": "assistant", "content": response.content})
```

The refusal branch removes the user turn with `messages.pop()`, so that it can't trigger more refusals, and prints a notice. Any other stop reason saves `response.content` as an `assistant` message.